A game studio wants its producer agent to work with tasks in Asana and pull requests in GitHub. The engineer started writing wrapper functions for each service and stored the tokens next to the agent's settings, which several teams share.

Claude Managed Agents can connect to MCP (Model Context Protocol) servers instead. These expose standardized third-party capabilities, for example Asana, GitHub or Linear.

The configuration is split in two. Agent creation declares which servers to connect to in the `mcp_servers` array, where each entry holds a `type`, a `name` and a `url`. That array has no auth field. The OAuth credentials go in a vault, a store of credentials that Anthropic manages on your behalf, and the vault is attached through `vault_ids` when a session is created. The split keeps secrets out of reusable agent definitions, so the studio's teams can share the agent without tokens inside it.